Claude for Enterprise is a plan for deploying Claude Code that builds on Claude for Teams. It adds three things: domain capture, role-based permissions and compliance API access. These come on top of what Claude for Teams includes, namely collaboration features, admin tools, SSO (single sign-on), billing management and server-managed settings. Claude for Enterprise is best for larger organizations with security and compliance requirements.